**How `deniedModels` and `availableModelsMatch` affect Default in Claude Code**

`deniedModels` and `availableModelsMatch`, managed settings in Claude Code v2.1.283 or later, also apply to the Default option. If either blocks the default model and no allowlist is enforced with `enforceAvailableModels`, Claude Code steps down in this order:

1. An unblocked version of the same model family
2. A permitted model in a lower-cost family: Sonnet, then Haiku
3. The first `availableModels` entry that names a permitted model

If no step finds a model, a session on Default refuses to start, with an error that names the key to fix.